Version `3.24.0` of `anthropic-java`, published under the group `com.anthropic`, is the Anthropic Java SDK, the library through which Java programs call the Claude API. The same three coordinates serve both major build tools, and only the notation changes. Maven spells them out as separate XML elements:

```xml
<dependency>
    <groupId>com.anthropic</groupId>
    <artifactId>anthropic-java</artifactId>
    <version>3.24.0</version>
</dependency>
```

Gradle joins them with colons into one string:

```groovy
implementation("com.anthropic:anthropic-java:3.24.0")
```